**Matter context in integration-management**

The `integration-management` skill in the corporate-legal plugin of Anthropic's claude-for-legal repository tells Claude to check `## Matter workspaces` in the practice-level CLAUDE.md. When `Enabled` is `✗`, the default for in-house users, practice-level context is used. When workspaces are enabled but no matter is active, Claude is to ask which matter applies, and the user answers by saying `practice-level` or by running:

```
/corporate-legal:matter-workspace switch <slug>
```

Claude is also told never to read another matter's files unless `Cross-matter context` is `on`.